**Summaries vanish after a model upgrade**

A language-tutoring app keeps month-long conversations with learners. It uses compaction, a beta feature in which the model summarizes the conversation, with `max_tokens` set to 4,096. After the developer switches from Claude Opus 5.5 to Claude Opus 5.6, long conversations often come back with no summary.

This matches what Anthropic saw when testing compaction. Claude Opus 5.6 produced longer summaries than Claude Opus 5.5 did, and at a `max_tokens` of 4,096 it frequently returned no summary at all for a long conversation.

The developer should give the summary more room by raising `max_tokens` to at least 16,000. If the app runs at `xhigh` or `max` effort, the setting should be at least 64,000, with the response streamed.